**Turns out our Legacy ZDR arrangement doesn't cover Claude Opus 5.6. Are we locked out of the model?**

You still have a route. Legacy ZDR means any zero data retention arrangement other than Enterprise Frontier Safeguards ZDR. When yours doesn't extend to Claude Opus 5.6, turn on 30-day retention for a workspace and send your `claude-opus-5-6` requests from that workspace. Doing so meets the model's retention requirement.

Pay attention to the setting's scope, because it covers the entire workspace. Any workload that needs to remain under Legacy ZDR belongs in a different workspace, and it has to run on a model that doesn't require retention. In practice you split the traffic, with Claude Opus 5.6 calls in the workspace that has retention enabled.